**Q: I'm new to the Anthropic Terraform provider. What does `anthropic_beta_bedrock_memory` actually represent, and if I move a memory to another path, does the way I refer to it change?**

The `anthropic_beta_bedrock_memory` resource represents a single memory, which is a text document at a path inside a memory store. Each memory has a unique ID of the form `mem_...`, exposed as the read-only `id` attribute. That ID is what you pass to retrieve, update or delete the memory.

Moving the memory doesn't alter the ID: it stays the same when the memory's path changes. A memory that goes from `/projects/foo/notes.md` to a different path is still addressed by the same `mem_...` value. The provider is in public beta, so breaking changes to configuration are possible.